The Viewer role, `roles/claude.viewer`, is one of three predefined Google Cloud IAM roles on Claude Models on Google Cloud (Anthropic managed). For agents, sessions, environments and vaults it carries exactly eight permissions, a `get` and a `list` for each resource: `agents.get`, `agents.list`, `sessions.get`, `sessions.list`, `environments.get`, `environments.list`, `vaults.get` and `vaults.list`. The remaining permissions on those four resources, for instance `agents.update`, `sessions.create`, `environments.processWork` and `vaults.verify`, come with `roles/claude.user` or `roles/claude.admin`.